**Q: Glob results in the TypeScript Agent SDK: alphabetical? What else is in there?**

They aren't alphabetical. The `Glob` tool, which finds file paths matching a glob pattern, returns a `GlobOutput` whose `filenames` array is sorted by modification time. Sort it yourself if you want name order.

Alongside `filenames`, the result always has `durationMs`, `numFiles` and `truncated`. Three more fields are optional and depend on the Claude Code version: `totalMatches` and `countIsComplete` require v2.1.191 or later, and `stoppedByMessage` requires v2.1.354 or later.

```typescript
type GlobOutput = {
  durationMs: number;
  numFiles: number;
  filenames: string[];
  truncated: boolean;
  stoppedByMessage?: boolean;
  totalMatches?: number;
  countIsComplete?: boolean;
};
```